**When a rule is in the Agent Skill but gets missed**

Imagine asking a Claude instance with an Agent Skill loaded for a regional sales report. It writes the query but leaves test accounts in, although `SKILL.md` mentions excluding them. The rule may not be prominent enough. Describe the miss to the Claude instance that helps refine the Skill. It might suggest rearranging content so the rule stands out, reworking the workflow section, or strengthening the language from "always filter" to "MUST filter".